Box, a plugin listed in the Claude plugin marketplace, brings a user's Box content directly into Claude Code, according to its listing. The listing names three kinds of work it supports there: searching files, organizing folders, and collaborating with a team. It says a user can do these things without leaving their workflow.